The `authentication` object of a Workload Identity Federation profile, a config file read by the Claude SDK and the `ant` CLI, holds `type`, `federation_rule_id`, `service_account_id`, and `identity_token`. The remaining fields, `version`, `organization_id`, `workspace_id`, and `base_url`, sit beside it at the top level.

```json
{
  "version": "1.0",
  "authentication": {
    "type": "oidc_federation",
    "federation_rule_id": "fdrl_...",
    "service_account_id": "svac_...",
    "identity_token": {
      "source": "file",
      "path": "/var/run/secrets/anthropic.com/token"
    }
  },
  "organization_id": "00000000-0000-0000-0000-000000000000",
  "workspace_id": "wrkspc_...",
  "base_url": "https://api.anthropic.com"
}
```